**How long an element reference lasts in the Claude browser toolset**

Navigation or a major re-render makes element references stale in the browser toolset of the Claude Messages API, and each reference applies only within the tab that produced it. These references, such as "ref_7", are returned by the `read_page` and `find` actions and let a later action point at an element on the page. The object that carries one as an action's target is called `BrowserRefTarget`.

```
BrowserRefTarget
  type: "ref"
  ref: string
```